**I was going to loop over page numbers when listing Workspaces with the Claude API. What's the page number parameter called?**

List Workspaces (`GET /v1/organizations/workspaces`) pages by cursor instead. A cursor is the ID of an object that marks your position in the list. Two optional query parameters take one: `after_id` returns the page of results immediately after the object with that ID, and `before_id` returns the page immediately before it.

```bash
curl "https://api.anthropic.com/v1/organizations/workspaces?after_id=wrkspc_01AbCdEfGhJkLmNpQrStUvWx" \
    -H 'anthropic-version: 2026-10-21' \
    -H "Authorization: Bearer $ANTHROPIC_API_KEY"
```

There is one exception to remember. When you filter with `user_profile_ids[]`, which selects Workspaces by attached user profile, `before_id` isn't accepted, so you can only move forward with `after_id`.